Pure logic was not enough for generating playable ads; the model also had to grasp abstract ideas such as "taste" and turn out an end product that users find genuinely attractive and fun. This requirement was set out, in Anthropic's case study, by the CTO and Co-Founder of the Tel Aviv playable-ad company Sett, Yoni Blumenfeld.